**Tokens are climbing but "Your spend" isn't**

*I understood "Your spend" on the Claude Console's User profiles page to be what the customer was charged. One linked customer has lots of requests and the number doesn't move. What's wrong?*

Nothing is wrong; the column measures something else. **Your spend** is your own cost, as the app owner, for that profile's requests, taken before Anthropic applies any credits. With Claude Platform OAuth linked billing (beta), a request that the linked customer pays for raises **Requests** and **Tokens** and contributes nothing to **Your spend**. Growing token counts beside a flat spend figure fit a customer who is paying for those requests.

You won't find the customer's charges on that page. It displays neither what the customer paid nor the customer's rates.